The seven Anthropic IAM roles of a Claude Enterprise Frontier Safeguards (EFS) Amazon S3 bucket are ingest, read, maintenance, media-erasure, verify, transcripts and review. Every setup creates all of them, used or not, so a later decision about what to store needs no update. The transcripts role writes, lists and permanently deletes under `transcripts/` and cannot read a transcript. The review role cannot read transcripts either, nor write, change or delete your responses. Within that role, only sessions with the source identity `anthropic-efs-review-removal` can delete.